An import in the middle of a file, a redefinition, or an unconventional variable name is handled more leniently inside a notebook in the anthropics/claude-cookbooks repository. The relaxed rules are E402 for mid-file imports, F811 for redefinitions, and N803 and N806 for variable naming. The general conventions are 100-character lines and double quotes, with formatting done by Ruff. Together these settings form the Claude Cookbooks code style.